Changing an existing workload identity federation rule in the Claude API means sending `POST` to the rule's own path, `/v1/organizations/federation_rules/{federation_rule_id}`. That call is Update Federation Rule. Retrieving the rule uses the same address with the `GET` method and is called Get Federation Rule. In each case `{federation_rule_id}` is replaced by the rule's ID, and the beta request carries an `org:admin`-scoped OAuth access token, not an Admin API key.